**Unmarked copying in a literature-review tool**

*I always assumed a model either quotes a passage or rewords it. Yet my paper summarizer on Claude Fable 5.1 hands back author sentences with no quote marks around them. Is there a fix?*

There is. When it summarizes documents, Claude Fable 5.1 reproduces source passages without marking them as quotations more often than Claude Fable 5 does. The remedy is one complete worked example in the system prompt. Give it three parts: what a user asked for, a response that handles the sources correctly, and one sentence saying why that response is correct. For your tool, that could be a request to compare two papers, a reply that rewords their findings, and a line pointing out that any borrowed phrase is marked.